**Thin research results in brief-section-drafter: what are my choices?**

Four. When the configured legal research tool returns few or no results for an authority the draft needs, the brief-section-drafter skill in Anthropic's claude-for-legal repository (litigation-legal plugin) has Claude state how many results came back and from which tool, note the issue or holding where coverage appears thin, and ask which option you want:

1. Broaden the search query.
2. Try a different research tool.
3. Search the web. Those results are tagged `[web search — verify]` and should be checked against a primary source before you rely on them.
4. Leave the `[CITE NEEDED]` marker, which flags a cite not yet pinned, and stop there.